**Which `allowed-tools` values count toward `privileged`**

`allowed-tools` is the frontmatter entry through which a Markdown file in a plugin pre-approves tools. The Claude Enterprise Plugins API considers it when setting `reach`, its summary of how far a version extends: a version that is not `remote` becomes `privileged` when it contains such a file. The rule covers skills, commands, and every other Markdown file. Two kinds of value are exempt. An empty value does not count, and neither does a value that lists one or more of `AskUserQuestion`, `TodoWrite`, and `ToolSearch` with nothing else.